At a sailing school, the maintenance agent added "new jib sheet fitted" to a dinghy's note, and the `edit` call succeeded. Around then, an instructor corrected the same note in the Claude Console. Later the file holds the instructor's text, and the agent's line has disappeared.

With memory stores in the self-hosted sandboxes of Claude Managed Agents (beta), `write` and `edit` change only the local copy, and your worker uploads it afterward. Here the memory changed in both the store and the sandbox since the previous sync, which makes it a conflict. For a store attached with `access: "read_write"`, the next sync overwrites the file with the store's version.

A successful tool call therefore doesn't prove that the edit reached the store. The agent receives no notice of the loss, and the developer's only evidence is a warning in the worker's log.